`bump-plugin-shas` is the maintenance loop among the plugin marketplace CI actions in the GitHub repository anthropics/claude-plugins-community, which its README marks as deprecated. It discovers stale external SHAs, validates inline at the new HEAD, and opens one pull request. The action uses no secret, but it needs two write permissions:

```yaml
contents: write
pull-requests: write
```

The other two actions, `validate-plugins` and `scan-plugins`, need only `contents: read`.